Paying or sending money, deleting an order and creating an account are examples of steps for which a user cannot switch off the approval request through a "don't ask me again" rule. A long history of past approvals does not bring them under that rule. Anthropic set this limit in the approval system of Claude Duet, its proactive agent that keeps working for a user even after the app is closed.